**Parent key, child's transparency log. Which parameter selects the child?**

Pass `organization_id`. A parent-organization key uses that parameter to say which enrolled child organization's Access Transparency transparency log it wants to read through the Compliance API. The log is in beta, so endpoints and response shapes can change.

If you use a generic client for C2SP tlog-tiles (the open format the log follows), it needs a thin wrapper that adds `organization_id` along with the `x-api-key` and `anthropic-version` headers. A child's log is created only when its first Access Transparency event is recorded after enablement. Until that happens, every transparency log endpoint returns `404` for that organization.